Half the labels are missing from a shipping port's cost dashboard. The developer sends every project lookup to Get Chat Project Usage, and the unlabeled rows all have IDs of a different shape.

The start of the ID decides which Claude Enterprise Analytics API endpoint supplies the name for a project in a Usage and Cost Analytics API report:

| ID starts with | Endpoint |
| --- | --- |
| `claude_proj_` | Get Chat Project Usage |
| `chan_` | Get Project Usage |

The `chan_` prefix belongs to the new projects experience. The dashboard should check each row's `claude_project_id`, call the endpoint that fits with the same Analytics API key used for the report, and read `project_name` from the matching `project_id`. Both endpoints are paged, and either can leave a project without a name. Reports by project are in beta and open only to Claude Enterprise organizations with access to project tags.